**`CreateAccountTelemetryDestination` and `UpdateAccountTelemetryDestination`: who should hold them**

`CreateAccountTelemetryDestination` and `UpdateAccountTelemetryDestination` are the IAM actions on Claude Platform on AWS that let a principal create a telemetry destination and change an existing one. Their reach is wide, because a destination can export telemetry from all of the organization's workspaces across all regions. Grant these two actions only to principals that you trust with the full set of that telemetry.